A developer at a real estate software firm, Yuki, has three wishes for MCP: a special extension for property listings, support for her company's billing arrangement, and a friendlier helper method in an SDK for defining tools. She has seen that one working group meets weekly and considers bringing all three there.

The MCP Transports Working Group would not take any of them. Its charter puts domain-specific extensions out of scope, which rules out the property listings idea. Implementation-specific product or business concerns are also excluded, which covers billing. SDK APIs and implementation details unrelated to transports are excluded too, and a tool-definition helper is one of those.

The SDK exclusion applies only to matters unrelated to transports. Official SDKs implement transport changes, and on those the Transports group coordinates with the SDK WG.